**Q: I thought reaching an MCP server wasn't something the Claude Messages API could do on its own. Has that changed?**

It changed on May 22, 2025, when Anthropic launched the MCP connector in beta. The MCP connector is the Claude API feature that allowed you to connect to remote MCP servers directly from the Messages API. Two qualifiers belong with that launch: the feature was announced for remote servers, and it shipped as a beta. It came out on the same day as Claude Opus 4, Claude Sonnet 4, and the betas of the Files API and the code execution tool.